Aiko is deciding whether to turn on an early-access feature for her team's mainframe rewrite. Her worry is a routine with no obvious caller being written off as unused after the analysis had already traced it.

The feature is the live pane of the code-modernization plugin for Claude Code, enabled with `CLAUDE_CODE_ENABLE_FUNCTION_HOOKS=1`. Its x-ray reads attach earlier analysis findings to each legacy file Claude reads. According to the pane's README, this stops the model from re-deriving what three stages already worked out, and from calling code dead that the map knows is reached.

X-ray reads also handle a path mistake. When a read misses because a cited path was taken from the workspace root, it is told where the file is under the legacy root. Aiko can see this activity, because the pane lists each such read with a short note.